The only engineer at a small design studio wants an internal agent to reach the team's chat, code repository, shared drive and task board. She dreads writing four separate login flows and four API clients. Anthropic's article "Building agents with the Claude Agent SDK" (September 29, 2025) points to the Model Context Protocol, or MCP, for this job. According to the article, MCP provides standardized integrations to external services and handles authentication and API calls automatically. A developer can connect an agent to tools like Slack, GitHub, Google Drive or Asana without writing custom integration code or managing OAuth flows. For the studio engineer, that means connecting her Claude Agent SDK agent to MCP servers for those services. The protocol takes on the sign-in and request handling she would otherwise have built and maintained herself.